Among the tasks that client-side fallback performs is redeeming fallback credit. Client-side fallback is the beta Claude SDK middleware that retries a refusal on another model, and it claims the credit without any code from the developer. The result shows up in billing: when a cached conversation is resent to the fallback model, it isn't charged as a second cache write. The retry is still a separate request at the fallback model's prices.